Every warning about the fleet-pricing agents at a car-rental company gets a manual reply from the lead developer, who pastes in the web address where colleagues can look into the problem. She would rather the emails carried a link themselves.

Her self-hosted Claude Managed Agents server adds one once `console.url` (environment variable `CMA_CONSOLE__URL`) holds the address where people open the server's console. Nothing is filled in by default, so risk detection alerts go out with no link until she sets it.

```yaml
console:
  url: https://cma.example.com
```

The address has to use `https` and can't have a path. Plain `http` is accepted only for `localhost` or a loopback address. If her settings file already has a `console` section, she adds `url` there, because a second `console` section keeps the server from starting. Then she restarts the server.